**Q: We run on Claude Platform on AWS. To remove a workspace from a telemetry destination, do I send my Anthropic API key to api.anthropic.com like everyone else?**

On Claude Platform on AWS, the beta Remove a Telemetry Destination Workspace request goes to a regional AWS host and is signed with SigV4 using your AWS credentials:

```bash
curl https://aws-external-anthropic.$AWS_REGION.api.aws/v1/organizations/telemetry_destinations/$DESTINATION_ID/workspaces/$WORKSPACE_ID \
    -X DELETE \
    -H 'anthropic-version: 2026-10-21' \
    --aws-sigv4 "aws:amz:$AWS_REGION:aws-external-anthropic" \
    --user "$AWS_ACCESS_KEY_ID:$AWS_SECRET_ACCESS_KEY" \
    -H "x-amz-security-token: $AWS_SESSION_TOKEN" \
    -H "anthropic-workspace-id: $ANTHROPIC_AWS_WORKSPACE_ID"
```

`$DESTINATION_ID` is the `tdst_...` destination, and `$WORKSPACE_ID` in the path is the `wrkspc_...` workspace that comes off its list. The `anthropic-workspace-id` header takes a separate variable, `$ANTHROPIC_AWS_WORKSPACE_ID`. Spans from the removed workspace stop under an `include` list and start under an `exclude` list.